**My Agent SDK app died with `Subprocess initialization did not complete within 60000ms`. Did Claude Code crash?**

That message reports a startup timeout. Your Agent SDK application launched a Claude Code process, the process didn't report in time that it was ready, and the application then stopped it. The Claude Code VS Code extension does the same to a process it launches. Slow plugins, MCP servers, hooks, disks, or network can each cause the delay. After the time limit, the message gives what Claude Code reported, for example:

```text
Subprocess initialization did not complete within 60000ms. Claude Code did not answer the initialize request and reported no SessionStart or Setup hook running. Slow plugins, MCP servers, hooks that Claude Code does not report, disks or network can each cause this.
```